A spreadsheet assistant on Claude Fable 5.2 moves its caching marker to the newest message on every turn, and its JSON serializer does not keep object keys in a stable order. The developer fears that both habits make earlier turns look rewritten, and is drafting a key-sorting layer.

That layer is unnecessary for preserved thinking. On Fable 5.2, the Claude API checks each replayed `thinking` block against the conversation that produced it, and an edit costs the reasoning after it. Three differences are disregarded: `cache_control` markers, JSON key order, and request parameters outside `system`, `tools` and `messages`.

The assistant can therefore keep moving markers and serializing as it does without failing this conversation check. The migration script `prefix_diff.py` mirrors those rules when comparing captured requests. A separate model check still decides whether the current model can read a block.